**Honestly, I only stream because every tutorial does. My job summarizes tens of thousands of archived support tickets into a database. Is streaming even the right tool?**

Probably not. Streaming on the Messages API delivers a response incrementally, which helps when someone or something uses the text as it arrives. Your summaries go to a database, and nothing needs them in real time. Claude Platform's batch processing fits that situation: it handles large volumes of requests asynchronously, for cases where real-time responses aren't needed. A simple test is to ask whether anything is waiting on each reply right now. A live chat window is, so stream that. An archive of old tickets isn't, so send it through batch processing.